An IT analyst at a logistics firm lacks admin rights in the company chat workspace and doesn't want an unfinished bot installed where real colleagues work. He needs somewhere safe to experiment.

Anthropic's Slack × Claude Managed Agents quickstart (`managed-agents/slack` in claude-quickstarts) recommends a Slack Developer Program sandbox: a free Enterprise Grid org with admin rights and fake users and channels. It is found under **Developer Program → Sandboxes** and is not the "agent quickstart".

1. Join the Slack Developer Program, activate by email and accept the ToS.
2. On the program dashboard, click **Provision Sandbox**, pick empty or pre-loaded with fake users and channels, and click again.
3. Finish setup from the email invite as Primary Org Owner, name the org and create at least one workspace.
4. Create the app against that sandbox workspace and develop normally.